Claude in Excel, the spreadsheet sidebar for working with Claude, responds well to a broad opening request when the workbook is inherited or unfamiliar. A good first prompt is: "Walk me through this model. What's on each tab and how does everything tie together?" Claude reads every tab before responding, which gives it full context for the questions that follow.